`federationRuleId`, `organizationId` and `workspaceId` sit under `api.wif` in the `values.yaml` of Anthropic's MCP tunnel Helm chart (Claude Platform, research preview). The first holds the `fdrl_...` ID of the Workload Identity Federation rule, and the second holds the organization ID, a UUID. The third, a `wrkspc_...` value, is set when the tunnel lives in a non-default workspace and the rule's service account is a member of it.

```yaml
api:
  wif:
    federationRuleId: "fdrl_..."
    organizationId: "00000000-0000-0000-0000-000000000000"
    # workspaceId: "wrkspc_..."
```